# How to Reveal a Hidden Tool Mid-Conversation (Claude API, Python)

This procedure uses mid-conversation tool changes, a beta Claude API feature, to give the model a forecast tool partway through a conversation. It assumes a supported model such as Claude Opus 5.5.

**Step 1: Pick a beta header.** Adding by reference, meaning naming a tool that was declared earlier, works under either `inline-tools-2026-09-15` or `mid-conversation-tool-changes-2026-07-01`. The first also permits adding by value, while the second is by reference only. On Bedrock Mantle and Vertex, the second is the only one offered.

**Step 2: Declare the tool up front and defer it.** A tool added by reference has to be present in `tools[]` already. Set `"defer_loading": True` next to `name`, `description` and `input_schema` so that it starts hidden:

```python
tools = [
    {"name": "get_weather", "description": "Get weather",
     "input_schema": {"type": "object", "properties": {"city": {"type": "string"}}}},
    {"name": "get_forecast", "description": "Get 5-day forecast",
     "input_schema": {"type": "object", "properties": {"city": {"type": "string"}}},
     "defer_loading": True},
]
```

The request now knows about `get_forecast`, but the tool stays out of the model's context until a `tool_addition` block surfaces it.

**Step 3: Append a system message.** Tool changes are content blocks, either `tool_addition` or `tool_removal`, carried by a `{"role": "system", ...}` message at the end of the existing `messages[]`:

```python
messages.append({"role": "system", "content": [
    {"type": "tool_addition", "tool": {"type": "tool_reference", "name": "get_forecast"}},
]})
```

**Step 4: Send the next request with `tools` unchanged.** The name inside the `tool_reference` points at the declaration from step 2, so the list needs no edit.